The team behind a logistics dashboard asks a Claude agent to produce a cleaned CSV of shipping routes. The run finishes, and a developer wants to know where inside the sandbox the file was written.

They are using a Claude Managed Agents (beta) outcome session, meaning a session where a `user.define_outcome` event states the deliverable and a grader checks it against a rubric. In such a session the agent writes its deliverables to `/mnt/session/outputs/`. Once the session is idle, those files are fetched through the Files API with `scope_id` set to the session's ID.

One condition matters if the team later moves the agent onto its own infrastructure. Self-hosted sandboxes have no `/mnt/session/outputs/` directory, so code or prompts that assume that path do not carry over to them.